**Is a Claude design system just a hidden setting? I figured that once it's made I can't really see or change it.**

It isn't hidden. A design system in Claude is an artifact in its own right: a page that you can open, edit and share. You'll find it on the Artifacts page alongside the rest of your work, and Settings > Design systems lists the ones you can use. Anyone with access can share theirs with specific people, while sharing with the entire organization or setting it as the default needs an organization owner. The feature is in beta on Pro, Max, Ultra, Team and Enterprise plans, and the Free plan doesn't offer it.